**What does `CreateStreaming` return, and how do I loop over it?**

*Anthropic C# SDK. Return type? New params class needed?*

Streaming methods in the SDK return `IAsyncEnumerable`, which you consume with `await foreach`. No new parameter class is involved: `client.Messages.CreateStreaming` takes a `MessageCreateParams` object, the same kind that you pass to `client.Messages.Create`.

```csharp
using System;
using Anthropic;
using Anthropic.Models.Messages;

AnthropicClient client = new();

MessageCreateParams parameters = new()
{
    MaxTokens = 1024,
    Messages = [new UserMessageParam { Content = "Write a short poem about rain" }],
    Model = Model.ClaudeOpus5_6,
};

await foreach (var message in client.Messages.CreateStreaming(parameters))
{
    Console.WriteLine(message);
}
```

The `await` keyword goes in front of `foreach`. Each pass through the loop body handles one chunk of the response as it arrives, so `message` here is a chunk and not the complete reply.